**Add, replace or keep: choosing an action for a fresh tool result**

Three actions are possible when a slow tool produces something new and Claude's previous reply was never stored in `messages`. Adding applies when the closing `user` message has no block for that call, and it works for running and final results alike. Replacing or keeping applies when a block for the call is already there, because a second result for the same call isn't allowed in that message. The existing content decides the choice. This is how async tools on the Claude Messages API handle a response that the application left out.